**Can the support vendor know about an organization that never opened a ticket?**

Yes. Even when nobody has asked for help, creating an organization causes Anthropic to pass details about it to its support vendor, and some later events, such as someone accepting an invitation, trigger another send. The details cover things like the organization's name, ID, plan, when it was created, and how many members and pending invitations it has. For Claude Desktop deployments run through the Enterprise Admin Console, this organization record counts as support data that Anthropic stores.